**Exchanged cloud credentials with no expiry time**

Sometimes a cloud provider hands the Claude Code agent proxy exchanged credentials without saying how long they last. Such credentials serve only the one triggering request and never enter the proxy's cache. In Anthropic's Compliance API feed this shows up as a missing expiry on the `ccr_agent_proxy_anthropic_oidc_token_exchanged` event. When the provider does return a lifetime, the moment the credentials expire is reported as a date-time in `credentials_expire_at`.